**Which Zoom skill lists these Android trigger phrases**

Seven phrases serve as triggers for one Android skill in the partner-built Zoom plugin for Claude: "contact center android", "zcc android", "zoomccinterface android", "zoomccchatservice", "zoomccvideoservice", "releasezoomccservice" and "android rejoin". The same skill carries this setting in its metadata:

```yaml
user-invocable: false
```

The skill with these triggers and this flag is `contact-center/android`, found in Anthropic's anthropics/knowledge-work-plugins repository and devoted to the Zoom Contact Center SDK for Android.